Customers building agents and applications on premises can work with three Claude model lines, Opus, Sonnet, and Haiku, in a deployment that AWS operates in their data center. Whether they can also use Claude Fable models will depend on geography, Anthropic said. This model lineup belongs to the offering called Claude via AWS AI Factories.